`fileSuggestion` is a Claude Code setting that runs your own command to supply `@` file path autocomplete in the prompt, replacing the built-in file suggestion. The key is unset by default, and in that state Claude Code uses the built-in one, which relies on fast filesystem traversal. A large monorepo may do better with project-specific indexing, such as a pre-built file index, and this key is how you connect one.

```json
{
  "fileSuggestion": {
    "type": "command",
    "command": "~/.claude/file-suggestion.sh"
  }
}
```